**Two delivery paths for `user_profile_already_linked`**

`user_profile_already_linked` reaches an app using Claude Platform OAuth linked billing (beta) by one of two paths:

- **Redirect URI:** If the person returns to the app, the redirect carries `error=user_profile_already_linked` and the app's `state` value. When the cause is that the organization already has a connection, `auth.claude.com` has already asked the person to contact the developer with this error code.
- **Token endpoint:** The code exchange returns the error if the conflicting connection was made after the approval.